**Shrinking an eval bill that gave the user pause**

The estimate for iterating on a Claude API app comes back and the user wavers. Four things can bring it down. The plan can have fewer rounds, each round can use fewer reps, or the judge can be a cheaper model. The fourth option keeps only the K cases whose results varied most across reps in the baseline run, with a closing full-set run on baseline and winner as confirmation. That last lever is called trimming to the discriminating cases.